If you cancel a running tool call in the MCP Inspector and your HTTP server never receives `notifications/cancelled`, check the protocol era. When the request's own SSE response stream is closed instead, you are seeing the cancellation signal of the 2026-07-28 Model Context Protocol revision, which the Inspector calls the modern era. The Inspector uses stream closure on modern Streamable HTTP connections only. Legacy connections, which predate that revision, and stdio connections are cancelled with the notification.